The Claude Security plugin for Claude Code is available in beta for all Claude Code users. It lets a user scan code for vulnerabilities, validate the findings, and patch them directly inside Claude Code. While doing so, it keeps all code inside the user's environment. The plugin belongs to Claude Security, Anthropic's product for finding and fixing vulnerabilities in a codebase.